**Which field on a plugin version matches `plugin_version` from the scan-completed event? I've tried comparing it with the ID and I'm about to try `manifest_version`.**

None of them match, so you can stop searching. In the Compliance API Activity Feed event `claude_plugin_security_scan_completed`, the `plugin_version` value isn't a version ID, and no field of a plugin version in the Claude Enterprise Plugins API corresponds to it. That includes `manifest_version`.

The mix-up is understandable, because plugin, version, and marketplace IDs in feed events are the same ones the Plugins API returns. `plugin_version` just isn't one of those IDs. Don't use it as a join key or as the `{version}` in a request path. For a version's scan state, read `content_scan` on the version itself.